**Q: My JWT has a boolean claim, `"deploy_approved": true`. Can I require it through the `claims` matcher on a Claude Platform federation rule?**

Use `condition` for that one. In a Workload Identity Federation rule's `match` block, `claims` is a map from string to string: each key names a top-level claim, and each value is the exact string that the claim must hold. An entry such as `"ref": "refs/heads/main"` fits that shape.

Boolean claims don't fit, and neither do numeric claims, nested claims, lists, or maps. Those need a `condition`, written in Common Expression Language (CEL), that evaluates to `true`:

```text
claims.deploy_approved == true
```

Keep the expression narrow, since a CEL condition that passes more tokens than you intended grants broader access than you intended.